**What comes back after a Message Batch is deleted**

After the Claude API deletes a finished Message Batch, it answers with HTTP status 200 and a JSON body. An example body looks like this:

```json
{
  "id": "msgbatch_013Zva2CMHLNnXjNJJKqJ2EF",
  "message_batch_id": "msgbatch_013Zva2CMHLNnXjNJJKqJ2EF",
  "type": "message_batch_deleted"
}
```

Here the `type` value reads `message_batch_deleted`, and the batch ID shows up in two fields. The beta API reference for the Delete a Message Batch endpoint names this returned object `BetaDeletedMessageBatch`.